**Stopping unprompted Claude replies across a whole Slack channel**

Replies from Claude to channel messages that never mentioned it can be switched off for everyone in a Slack channel with one post. The post has to go at the top level of the channel; a thread is the wrong place for it. Its effect is channel-wide, not personal to the sender, and Claude answers with a confirmation. The text to send to Claude Tag is:

```
@Claude only respond in this channel when someone @-mentions you
```